Her listener class is written, and Fatima now needs her conference-room kiosk app to connect to the meeting's sound and tell her whether the connection worked.

The Zoom plugin's architecture guide for the Zoom Windows Meeting SDK does this in a function called `SetupAudioFeatures()`. It gets the audio controller from the meeting service, exits with an error if the pointer is null, registers the listener, and joins VoIP audio:

```cpp
IMeetingAudioController* audioCtrl = meetingService->GetMeetingAudioController();
if (!audioCtrl) {
    std::cerr << "Failed to get audio controller" << std::endl;
    return;
}

audioCtrl->SetEvent(new AudioEventListener());

SDKError err = audioCtrl->JoinVoip();
if (err == SDKERR_SUCCESS) {
    std::cout << "[AUDIO] Joined VoIP successfully" << std::endl;
}
```

`AudioEventListener` is the app's subclass of `IMeetingAudioCtrlEvent`. `JoinVoip()` returns an `SDKError`, and the example prints its success message only when that value equals `SDKERR_SUCCESS`.